**List Workspace Rate Limits (Claude API)**

List Workspace Rate Limits is a Claude API endpoint that lists the rate limits of one workspace. It is called with the GET method at `/v1/organizations/workspaces/{workspace_id}/rate_limits`. The route has a single path parameter, `workspace_id`, a string holding the ID of the workspace whose limits you want to read.

```bash
curl https://api.anthropic.com/v1/organizations/workspaces/$WORKSPACE_ID/rate_limits \
    -H 'anthropic-version: 2026-10-21' \
    -H "Authorization: Bearer $ANTHROPIC_API_KEY"
```